To stop Claude from opening with small talk, a screenwriting tool on Claude Opus 4.1 writes the first word of the reply itself. Each request closes with an assistant message containing "INT." so that the model continues straight into a scene heading.

This technique is called prefill, and Claude Opus 5.6 rejects it: a request whose last message is a prefilled assistant turn gets a 400 error. Code moving from Claude Opus 4.5 or Claude Opus 4.1 has to drop it.

Two replacements exist. Structured outputs fit when the goal is JSON that follows a schema. System prompt instructions fit this tool, which wants formatted prose. In the Python SDK, the request now ends on the user turn:

```python
client.messages.create(
    model="claude-opus-5-6",
    max_tokens=1024,
    system="Begin every reply with a scene heading such as INT. or EXT.",
    messages=[{"role": "user", "content": "Write the lighthouse scene."}],
)
```